**Decision guide: separating ZDR traffic by where you access Claude**

An eligible platform that offers zero data retention (ZDR) on Covered Models under Legacy ZDR keeps three groups of traffic apart: eligible customers, all other customers, and internal usage. The way to keep them apart depends on how the platform reaches Claude.

| How you reach Claude | How to separate the groups |
|---|---|
| Without a cloud platform | Create a Claude Console workspace per group and an API key in each workspace. With a key scoped to the organization, send a workspace ID header on each request instead. |
| Amazon Bedrock | Use a separate AWS account per group and send the IDs to your Anthropic account team. |
| Claude Models on Google Cloud (Google managed) | Use a separate Google Cloud project per group and send the IDs to your Anthropic account team. |
| Claude Platform on AWS | Use workspaces, and specify the workspace on each request instead of creating a key per workspace. |
| Claude Models on Google Cloud (Anthropic managed) | Use workspaces, and specify the workspace on each request instead of creating a key per workspace. |
| Microsoft Foundry | Ask your Anthropic account team. |

Google Cloud appears twice, so establish whether your deployment is Google managed or Anthropic managed before choosing a row.

Every cloud row shares two timing rules. Contact your Anthropic account team before you accept the Platform Zero Data Retention terms, and leave eligible traffic where it is until the team confirms that ZDR is on.

Where workspaces do the separating, your product makes the choice for each Covered Model request, based on whether the customer behind it is eligible for ZDR.